# Decision guide: string, text block or image block?

Each message sent to the Claude Messages API (`POST /v1/messages`) has a `content` value that is either one string or an array of typed content blocks. What the message needs to carry decides the form.

**Plain text only: use a string.** It is shorthand for a single block of type `"text"`, so these two messages are interchangeable:

```json
{"role": "user", "content": "Hello, Claude"}
```

```json
{"role": "user", "content": [{"type": "text", "text": "Hello, Claude"}]}
```

**Text with caching or citations: write the block out.** The optional `cache_control` and `citations` fields belong to the text block, alongside `type: "text"` and a `text` string with a minimum length of 1. Setting `cache_control` to `{"type": "ephemeral"}` makes that block a cache control breakpoint with the default time-to-live of 5 minutes (`"5m"`). Add `"ttl": "1h"` for one hour.

**A picture: use `type: "image"` and pick a `source`.**

| You have | `source.type` | Other fields |
|---|---|---|
| The image bytes | `base64` | `data`, `media_type` |
| A web address | `url` | `url` |
| A file ID | `file` | `file_id` |

For `base64`, `media_type` must be `image/jpeg`, `image/png`, `image/gif` or `image/webp`.

Text and images can share one array:

```json
{
  "role": "user",
  "content": [
    {"type": "image", "source": {"type": "base64", "media_type": "image/png", "data": "<base64 data>"}},
    {"type": "text", "text": "What does this chart show?"}
  ]
}
```